On call one evening, a site reliability engineer needs to check the state of her team's deployed coding agent, but the helper command that came with the SDK package won't start. Her team forked the Long-Horizon Coding Agent demo, the archived re:Invent 2025 repository anthropics/riv2025-long-horizon-coding-agent-demo, whose LEARNINGS.md describes the `agentcore` CLI as broken. Its workaround is to handle all runtime management directly with the AWS CLI:

```bash
aws bedrock-agentcore-control create-agent-runtime ...
aws bedrock-agentcore-control update-agent-runtime ...
aws bedrock-agentcore-control get-agent-runtime ...
```

For her question, `get-agent-runtime` is the command to run. The team's scripted steps need no change, because the demo's Makefile targets, such as `make deploy-infra` and `make update-runtime-env`, already call the AWS CLI. Only ad-hoc commands typed by hand are affected by the broken tool.